"I have the list, so where are the words?" asks a developer at a hotel chain on Claude Enterprise. Her knowledge-base importer lists cloud conversations with Claude and gets only IDs, owners and dates.

The Compliance API splits remote sessions (Cowork sessions in the cloud and Claude Tag sessions, for example) across two endpoints. `GET /v1/compliance/apps/sessions/remote` lists metadata, and `GET /v1/compliance/apps/sessions/remote/{session_id}/messages` returns one session's transcript. Both are limited to Claude Enterprise organizations and need a Compliance Access Key with the `read:compliance_user_data` scope; an Admin API key gets 403 Forbidden.

```bash
curl --fail-with-body -sS \
  "https://api.anthropic.com/v1/compliance/apps/sessions/remote/cse_01WpQrStUvXyZaBcDeFgHjK6/messages" \
  -H "x-api-key: $ANTHROPIC_COMPLIANCE_ACCESS_KEY" \
  -H "anthropic-version: 2026-10-21"
```

She should pace the importer, because calls to either endpoint count against two limits: the shared Compliance API rate limit and a second request budget specific to these endpoints.